"Make artifacts visible" is a rule for setting up a `/claude-api hillclimb` eval of a Claude app whose flow consumes or produces visual or structured material. It covers input images and PDFs, computer-use screenshots, generated HTML, SVG or plots, and files the model wrote. For each of these, a human reviewing a case should be able to look at the content itself instead of a filename: rendered in the Transcripts tab with the full viewer, or opened from the referenced path otherwise.